At an insurance company, a platform administrator routes Claude Code traffic through a Claude apps gateway to several upstreams, the providers that serve the model requests. She has two complaints. One upstream receives models she never meant for it, and another is sometimes slow to begin responding.

Claude Code 2.1.295 addressed both. Every gateway upstream gained an optional `models` list. Only the listed models are sent to that upstream, and this holds on failover too. One `*` in an entry acts as a wildcard.

For the slow starts, the release added support for `timeouts.upstream_ttfb_ms` on Bedrock, Vertex, Foundry and other cloud upstreams. A value she sets limits how long a stream may take to start there. Once that time passes, the request fails over or gets a 502.